Flagging which meeting participant has a poor network takes a short condition in the Zoom plugin's Windows Meeting SDK example. If the reported quality `level` is at or below `Conn_Quality_Bad`, the code writes an alert that includes the affected `userId`, and the example notes that a UI notification could be triggered there as well.

```cpp
if (level <= Conn_Quality_Bad) {
    std::cout << "[ALERT] Poor network quality for user " << userId << std::endl;
    // Could trigger UI notification here
}
```

This condition is the body of the `QualityMonitor` class's override of `onUserNetworkStatusChanged(MeetingComponentType type, ConnectionQuality level, unsigned int userId, bool uplink)`.